Finding a link by eye feels wasteful to the developer of an API-onboarding tutor, whose target pages are mostly plain links, a search box, and a button. Could Claude refer to those items by label?

With the browser use tool on Claude Platform (`browser_toolset_20260801`), it can. The member tool `read_page`, called for example with input `{"filter": "interactive"}`, is answered with text in which every element carries a reference. The application's executor (its browser-driving code) produces that text:

```
link "Documentation" [ref_1]
link "Getting started" [ref_2]
textbox "Search docs" [ref_3]
button "Search" [ref_4]
link "Pricing" [ref_5]
```

Given this result, a supported model such as `claude-opus-5-6` holds references it can act on directly. Its next turn can click `ref_2` to open the getting-started page, and no screenshot is needed to locate the link first. The text travels back in a `tool_result` that echoes `"toolset_name": "browser"`.